**Finding out whether review instructions were dropped for size**

If a review seems to have missed instructions written in REVIEW.md, a size limit is one possible reason: instructions that go over it may be shortened or omitted from the review. A report of this was added on September 22, 2026, in the Claude Code 2.1.280 release, stating which file was affected and which limit it exceeded. The place to look for that report is the Code Review check run.